**Long jobs that outlast the login**

A research coordinator hands Claude a long literature-sorting job and walks away. Her company's sign-in issues short-lived credentials, and she worries that the job will lose its login before it finishes. To be safe, she has been chopping the work into small pieces.

Her company runs a third-party (3P) deployment of Claude Desktop. Version 1.19367.0 (2026-07-07) added support for background agents in 3P deployments: long-running tasks stay signed in after the identity provider's access token expires. The identity provider is the service that signs her in, and the access token is the credential it issues. Once her computer has that update, the token's expiry does not sign a long-running task out, so she no longer has to size each piece of the job around the token's lifetime.